Two weeks after a rollout, Amara, an engineering manager, notices that one contractor's Claude Code sessions follow none of the company's rules. He is an organization member, but he logged in with different credentials.

That is how the Enterprise Admin Console works for Claude Desktop third-party (3P) organizations. Signing in to the organization from Claude Code is each developer's choice. When a developer skips the sign-in or signs in with other credentials, the console settings aren't applied in the terminal or in VS Code.

The console itself can't require the sign-in. A small managed settings file deployed to the developer's computer can require it, but that file also stops Claude Desktop from working on that computer. If the contractor relies on Claude Desktop, Amara can send him the sign-in instructions again. If he doesn't, the file is an option.